The claude-tag-plugins Individual Contributor License Agreement v2.2 says that it exists for the protection of the Contributor as well as the protection of Anthropic and its users. Signing it does not change a Contributor's rights to use their own Contributions for any other purpose. Apart from the license granted to Anthropic and to recipients of software that Anthropic distributes, the Contributor reserves all right, title, and interest in those Contributions.